Sessions without saved notes run fine for a vineyard's harvest-planning agent, but every session with notes attached fails. The developer had mounted a read-only volume at `/mnt/memory/user-preferences` to keep those files safe.

The mount is the cause. In a Claude Managed Agents self-hosted sandbox (beta), the worker creates each memory store's `mount_path` directory itself when it claims a session. It fails the work item if anything already exists at that path, and a mount puts a directory there. Remove the volume and prepare only the parent directory, writable by the user that the worker runs as (macOS hosts follow a separate preparation):

```bash
sudo mkdir -p /mnt/memory && sudo chown "$USER" /mnt/memory
```

To keep the files unchanged, attach the store with `access: "read_only"`, disable `bash`, and give the agent no custom tools or MCP servers that write to the sandbox's filesystem.